**Does the reply after a tool result continue the earlier message?** *I key my records by message ID and wondered whether the Claude Messages API reuses it once the tool output is in.*

In Anthropic's weather example it is a new message with its own `id`. The tool call came back as `msg_014p7gG3wDgGV9EUtLvnow3U`. After the `get_weather` result "Morning fog, then sun. High of 64°F, wind 15 mph." was sent, `claude-opus-5-6` returned:

```json
{
  "id": "msg_018gCsTGsXkYJVqYPxTgDHBU",
  "role": "assistant",
  "content": [{ "type": "text", "text": "Bring a windbreaker, sunglasses, and water." }],
  "model": "claude-opus-5-6",
  "stop_reason": "end_turn",
  "usage": { "input_tokens": 720, "output_tokens": 41 }
}
```

The content is one `text` block with the answer, and `end_turn` tells your loop that no further request is needed.